**Finer than daily for a project report?**

*We saw a usage spike and want hourly or minute-level detail per project from the Usage and Cost Analytics API. Possible?*

Yes, over short ranges. When a request groups by project or project tag, `time_bucket_width` of `1h` allows up to 3 days, and `1m` allows up to 6 hours. Each permits at most 1 project tag in `group_by[]`, and setting the width makes `ending_at` required.

Neither `1h` nor `1m` is supported if the request also groups by another dimension, such as `model`. You can still add `cost_type` or `token_type`, since they don't count as another dimension. Breaking any of these limits returns a `400` error. Grouping by project or project tag is in beta, with the header `analytics-usage-cost-2026-08-24`.